Some managed settings on a computer lose their effect in Claude Code while a developer is signed in to an Enterprise Admin Console organization, and whether an admin can restore them varies. The console can't set added directories, display preferences, or `claudeMdExcludes`, so these fall to each developer's own settings. The ones an admin can bring back by entering them in the console are `companyAnnouncements` and a `false` value for `autoMemoryEnabled`.